**Q: Hi! I'm trying the email-agent demo from anthropics/claude-agent-sdk-demos, and I figured short button text like "Send email" would look tidier. How much detail is the agent supposed to put on its action buttons?**

A lot. In the demo's v2 actions design, the chat agent creates action instances, which are templates filled in with precise parameters and shown as clickable buttons. Those instances are meant to be highly specific, with full context in both the label and the description. "Send email" counts as too generic. A good instance includes fields like these:

```typescript
label: "Send payment reminder to ACME Corp for Invoice #2024-001",
description: "Invoice #2024-001 ($5,000) is 15 days past due",
```

The label names the customer and invoice, and the description adds the amount and how late it is.